**`/tmp/claude-execution-output.json`**

`/tmp/claude-execution-output.json` is the file to which the Claude Code base action writes its execution logs, as JSON. The base action is the GitHub Action in the `base-action` directory of anthropics/claude-code-action that runs Claude Code within GitHub workflows. Its CLAUDE.md lists a JSON streaming output format for execution logs among the key design patterns and gives this path among the important technical details.